While wiring a Claude Code plugin to her company's remote service, a backend engineer hits a certificate error and is tempted to switch off the check or fall back to an unencrypted address.

The plugin-dev toolkit's mcp-integration skill advises against both. Its server types reference, which describes the kinds of MCP (Model Context Protocol) servers that plugins can use, gives four network security rules: always use HTTPS or WSS (secure WebSocket), validate SSL certificates, don't skip certificate verification, and use secure token storage.

In configuration, that means URLs beginning with `https://` for SSE and HTTP servers and `wss://` for WebSocket servers:

```json
{
  "realtime": {
    "type": "ws",
    "url": "wss://mcp.example.com/ws"
  }
}
```

She leaves verification switched on, keeps the encrypted address, treats the certificate error as something to resolve, and stores the service's tokens securely.